An IT administrator, Kwame, ported an inventory helper from Linux to his company's Windows desktops. On Linux it saved its state when `SIGINT` arrived. On Windows, the state is missing after Claude Code sessions end.

The helper is a stdio MCP server, a Model Context Protocol server that Claude Code runs as a local process, and the shutdown cue depends on the platform. On Windows, Claude Code first closes the server's stdin. If the process is still running 300 milliseconds later, Claude Code ends the server's process tree.

Kwame should make the Windows build treat the closing of stdin as its cue to shut down, then save state and exit within those 300 milliseconds. The `SIGINT`, `SIGTERM` and `SIGKILL` sequence his code was written for is what Claude Code uses on macOS and Linux.